`max_list_cost` is the object inside a Claude Managed Agents (beta) session `budget` that holds the spending cap. Its name varies by SDK: Java and PHP use `maxListCost`, while C# and Go use `MaxListCost`. It carries an `amount`, given in US cents as a string, and a `currency`, for which `USD` is currently the only supported value. Next to it, the budget's `type` field always takes the value `limit`.

```json
{"type": "limit", "max_list_cost": {"amount": "500", "currency": "USD"}}
```

This budget caps the session at $5.